# Self-test: the AskUserQuestion tool

These questions cover the built-in Claude Code tool `AskUserQuestion` as it appears in messages from the Python Agent SDK.

**What is the tool for?**
Claude calls it to put clarifying questions to the user while a task is executing.

**Can one call hold five questions, each with six choices?**
No. The `questions` list takes between one and four entries, and each entry offers between two and four `options`.

**Is "Authentication method" a valid `header`?**
It is too long. A header is a very short label shown as a chip or tag, with a maximum of 12 characters. The complete wording belongs in the `question` string.

**How does a question permit more than one choice?**
Its `multiSelect` boolean is set to true.

**What is the difference between an option's `label`, `description` and `preview`?**
The label is the display text and runs 1-5 words. The description explains what the option means. The preview is optional content that is rendered when the option has focus.

**A user ignores the choices and types a sentence of their own. Where does it go?**
It lands in the `response` key of the tool's output. With that key set, the answer list is replaced, and Claude gets "The user responded: ..." instead.

**An output contains `"afkTimeoutMs": 60000`. What happened?**
The dialog auto-resolved after the user had been inactive for 60000 milliseconds.

**And if an output has no `afkTimeoutMs` key?**
That is the form the output takes when the user answered. The key is only set for a dialog that resolved on its own through inactivity.